A dashboard can be built before any real data is supplied. Working from a description alone, Claude makes up a realistic sample dataset shaped like the schema the user described. The dashboard itself must carry a note saying its data is sample data, and the user receives instructions for replacing it with real data. These directions come from `/build-dashboard`, a skill of the Data Analyst plugin in Anthropic's anthropics/knowledge-work-plugins repository.